Someone who already has a spreadsheet may want Claude to study its data, pull out insights, or change its contents instead of starting from a blank workbook. Anthropic shows that kind of work on existing spreadsheets, alongside the generation of new ones, in a desktop sample built with Electron and the Claude Agent SDK. That sample is the Excel Demo, which Anthropic intends for local development and warns against using in production or at scale.